Reversia co-founder Anatole Rozan said the translation apps already available on Shopify had "massive gaps." In his words, "The translations themselves were literal and low quality, and most apps capped the number of languages you could add." Anthropic's case study of Reversia, a Shopify translation platform, lists further problems with those tools. Key content types such as metafields and metaobjects, which hold structured store data, often went untranslated entirely. Internal linking for SEO (search engine optimization) was broken or ignored.